A freelance developer named Tomás has a working first-time sign-in for a client's whiteboarding app inside Zoom. Now he is adding a step that asks existing users for more permissions, and he wonders whether he must write a second handler for the result.

He does not. In the Zoom Apps SDK in-client OAuth example, part of the partner-built Zoom plugin in anthropics/knowledge-work-plugins, calling `zoomSdk.promptAuthorize()` fires the same `onAuthorized` listener as the initial authorization, and the event is handled the same way. The handler he already has takes `code` and `state` from the event and posts them to the backend, which exchanges the code for tokens:

```javascript
zoomSdk.addEventListener('onAuthorized', async (event) => {
  const { code, state } = event;

  const response = await fetch('/api/auth/token', {
    method: 'POST',
    headers: { 'Content-Type': 'application/json' },
    body: JSON.stringify({ code, state })
  });
});

await zoomSdk.promptAuthorize();
```